**I was going to estimate costs on the token counting endpoint before migrating from Claude Fable 5, using our real payloads with a forced tool. Counting doesn't run the tool, so that's fine on `claude-fable-5-2`?**

It fails there too. Both forced forms of `tool_choice` return a 400 `invalid_request_error` on `claude-fable-5-2`, and the token counting endpoint rejects them as well.

| `tool_choice` | Claude Fable 5 | Claude Fable 5.2 |
|---|---|---|
| `{type: "auto"}` | accepted | accepted |
| `{type: "none"}` | accepted | accepted |
| `{type: "any"}` | accepted | 400 error |
| `{type: "tool", name: "..."}` | accepted | 400 error |

Change the payloads to `auto` before counting, or to `{"type": "none"}` for a turn that must not call tools.